Two engineers reviewing a Model Context Protocol (MCP) server disagree about how it should report on background jobs. One quotes a proposal he found marked "Final" and says the label settles the matter. The other suspects the protocol has moved on.

The proposal is SEP-1686, "Tasks", created on 2025-10-20, and the second engineer is right to be cautious. Final status means the document is kept as a historical record of the design as accepted, namely the experimental tasks feature that shipped in the `2025-11-25` specification. A task there is a primitive with an ID that can be used to query state and results. Protocol changes made after finalization are not reflected in SEP-1686, so the pair should settle the review against the current MCP specification and its changelog, which hold the authoritative requirements.